The cwc-makers plugin is one of Anthropic's own plugins in the `claude-plugins-official` marketplace for Claude Code. It provides onboarding for the Code-with-Claude Makers Cardputer kit, whose page is at claude.com/cwc-makers. The hardware it targets is the M5Stack Cardputer-Adv. With the plugin in place, Claude takes care of setting up that device, and the user starts the process by typing the `/maker-setup` slash command.